**Claude only powers a fixed "summarize" button in our app. Do I still need a user profile per customer for Enterprise Frontier Safeguards?**

Probably not, but confirm two things. Run the test for promptable and non-promptable offerings to check that end users can't send open-ended prompts and get open-ended output, and confirm that your company holds the key and bucket. If both hold and you're on Claude Platform, Enterprise Frontier Safeguards (EFS, in beta) needs no eligibility check, and one user profile serves your whole application. A user profile is the API record that lets Anthropic tell one customer's or application's requests apart from others. On a cloud platform you can't simply start down this path: ask your account team first, and that includes Claude Platform on AWS.